# Decision Guide: Should Queued Messages Survive an Interrupt?

Interrupting a Claude Code session raises the question of what happens to user messages that were waiting. The answer depends on how the interrupt is sent. In both cases the reply, on Claude Code v2.1.205 or later, is an interrupt receipt of type `SDKControlInterruptResponse`, with a `still_queued` list and an optional `cancelled` list.

**Use `interrupt()` in the TypeScript Agent SDK when waiting messages should still run.** The receipt's `still_queued` names the pending messages by UUID, whether they were sitting in the queue or had already been taken off it for the next turn. Provided the session's first turn has started, Claude Code processes them afterward unless you cancel them first, sometimes combining several into one turn.

**Use `cancel_queued: true` when the interrupt should discard them too.** This option is for a client that drives the CLI's control protocol directly and sets the field on the `interrupt` control request. Every message that would have been in `still_queued` moves to `cancelled`, `still_queued` comes back empty, and none of those messages run.

**The SDK method doesn't offer this option.** `interrupt()` never sends `cancel_queued`, which is why the receipts it resolves with lack `cancelled`.

**Check support before depending on cancellation.** Claude Code v2.1.219 and later lists `interrupt_cancel_queued_v1` in `SDKSystemMessage.capabilities`. An older CLI ignores the field and runs the queued messages as usual.

**Both lists have the same limits.**

* A message appears only if it was enqueued with a UUID, so an empty array leaves open that something else will run.
* Main-thread messages are covered; those addressed to a subagent are not.
* Unfamiliar UUIDs, such as session-scoped scheduled task triggers, can show up and should be ignored rather than raised as errors.